**Worked example: a git worktree session in Claude Code 2.1.211**

A developer runs Claude Code 2.1.211, Anthropic's terminal coding tool, in a git worktree, which is a second working directory of the same repository. The session passes through four behaviors that this version and the releases just before it introduced.

*Startup.* Her permission rules include one of the form `Write(path)`, so a warning appears. Version 2.1.210 added this startup warning for `Write(path)`, `NotebookEdit(path)` and `Glob(path)` rules, and the forms to use in their place are `Edit(path)` and `Read(path)`. She rewrites the rule.

*An approval.* Claude Code asks permission for a command, and she chooses "always allow". Since 2.1.211 saves such rules at the repository root, her approval persists when she opens a later session or moves to another worktree.

*Delegation.* The session hands some reading to a subagent, a helper agent working on its behalf. Content that a subagent reads can be a route for indirect prompt injection, where instructions are planted in the material itself. The Agent tool was hardened against that route in 2.1.210.

*Cleanup.* By now she has renamed the worktree's branch, and she presses Ctrl+X in agent view, the list of sessions. Under the rules set in 2.1.208, Ctrl+X deletes renamed-branch worktrees but never destroys commits that have not been pushed. If the worktree is kept, its session row remains in the list. Should she reuse the same worktree name later, it resets to the current base.